**Can Optilogic tell me where to hold buffer inventory and what a service target would cost?**

Optilogic's listing in the Claude Marketplace says that it can do both. Buffer inventory is usually called safety stock, the extra units held to cover uncertainty in demand or supply. Optilogic says it can place safety stock across the full supply chain network. It also says users can see what it costs to hit a given service level, which is the target for how reliably demand is met. An inventory planner with a particular service level in mind would use it to see the stock placement across the network and the cost of reaching that target.